**I'm brand new to Zoom development. What do I need to have in hand before I can create signatures for the Meeting SDK?**

Two things, according to the Meeting SDK authorization reference in the Zoom plugin from Anthropic's knowledge-work-plugins repository. The first is a Meeting SDK Key and Secret, which you get from the Zoom Marketplace at marketplace.zoom.us, and you have to sign in there to obtain them. The second is server-side code that generates the signatures. A signature here is a JWT (JSON Web Token) that authenticates a user joining a meeting. The Key goes into the token as the `sdkKey` claim and the Secret signs it, so the code has to run on a server where the Secret stays protected.